After editing an automated job's sign-in rule, an administrator at a retail chain needs to know where it can now be used: one workspace, several, or everywhere. Her script reads a single field and may miss the others.

The `FederationRule` object returned by the Claude API's Update Federation Rule endpoint carries three workspace fields: a boolean, a single string and an array of strings.

```json
{
  "applies_to_all_workspaces": true,
  "workspace_id": "workspace_id",
  "workspace_ids": [
    "string"
  ]
}
```

When `applies_to_all_workspaces` is true, the rule is enabled for every workspace, including ones created later. For rules enabled that way or via `workspace_ids`, the target service account must be a member of the workspace; rules with only the legacy `workspace_id` binding don't enforce this. Sending `workspace_id` returns 400 if the rule is enabled for more than one workspace. The call needs an `org:admin` OAuth access token, never an Admin API key.